A furniture-assembly helper on the Claude API sometimes skips the step about tightening bolts last, and its developer hopes that fixing this will lift the eval score by ten points. A count of the train cases shows that the habit costs two points in total.

Two points is the most this fix can earn. In eval hill-climbing, a fix recovers at most what the cases showing the targeted behavior now lose. The analyzer subagent, which reads train transcripts and proposes the round's change, is therefore asked to state how many cases show the behavior and how much of the target metric it costs across them.

That figure is compared with the noise floor, the score movement that chance alone produces. With a floor of about ±4 points, even a perfect fix would be invisible, so the analyzer says so instead of proposing a change.